A conversation begun on the home screen of Claude Desktop on third-party (3P) can be a task, wherever the device is able to run tasks. The set of such devices depends on the version: Windows devices with the legacy `.exe` install belong to it from Claude Desktop 20.10192.0, and devices unable to run Claude's virtual machine belong to it from 20.3155.0. This treatment of home-screen conversations applies while Unified Claude is on.